While copying a live-typing feature into his own tutoring app, a programmer worries that the partial text may stop short of the finished message, or that a bubble may hang open after a failure.

The Chat SDK × Claude Managed Agents quickstart (anthropics/claude-quickstarts) settles both with a rule: "The buffered event is the truth." The buffered event is the complete `agent.message`. According to the quickstart, previews, the text fragments streamed beforehand, are best-effort, never persisted and always a verbatim prefix of the final text. Reconciling means sending whatever the preview did not cover and then ending the post:

```ts
final.slice(sent.length)
```

Here `final` is the buffered text and `sent` is the text already streamed. If a model request errors and its buffered event never comes, `span.model_request_end` closes the preview.